A graduate student is writing a paper on how software companies pick an AI model. He wants a case where the way the model is hosted influenced the decision.

Sentry, the software monitoring platform, is such a case. According to Anthropic's case study, Sentry selected Claude for Seer, its AI debugging agent, after evaluating multiple AI models, and security factored heavily. Running Claude through Vertex AI let Sentry minimize data shared outside Google Cloud.

Indragie Karunaratne, Sentry's Senior Director of Engineering, AI/ML, gave two concrete results: “We were able to preserve data residency for our customers and avoid having to add a new subprocessor by using Claude through Vertex AI.” This selection came first. Sentry had already chosen Claude for Seer by the time it adopted Claude Managed Agents to extend Seer from diagnosis to automated fixing.